**Content that stays in the Claude Science app**

Several kinds of content from the standalone Claude Science app stay where they are when work is added to Claude: older versions of files, files that look like credentials, hidden files, bookmarks, side chats, unsent comments, other tools' results, helper agents' replies and earlier versions of edited messages. Most code that Claude ran does come over, as separate files in the project together with what it printed, and it doesn't show in chats. For organizations with HIPAA compliance enabled, the printed output is left out unless moved content repeats it.